A podcast app asks Claude to put episode suggestions in order for a listener, and its eval scores pairwise ordering across cases. When the developer carves the cases into two piles, the metric breaks into fragments inside each pile.

Eval hill-climbing has a separate approach for a cross-case metric such as pairwise ordering or ranking, or anything else that fragments inside a slice. The same approach applies when the eval set is small. The data is not split. Each round scores the whole set, and reps (repeated runs of each prompt) tighten the noise. The analyzer, which reads transcripts to propose changes, looks at a few targeted failure transcripts instead of a fixed slice. With nothing held out, the per-round scores are labelled directional in the report.